An organization can lack a recommended control entirely and still see it rated as passing in claude.ai Security posture. This happens after a person records that the control is missing and that the organization accepts the risk. For as long as that statement is in effect on an automatic control (one checked automatically) or a manual control (one decided by a person), the result is `passed`. The attestation value responsible is `accepted_risk`.